# Comparison: the generic `ToolUseBlock` and `ComputerKeyToolUseBlock`

A tool-use block in the Claude Messages API describes one call to a tool. The union type `ToolsetToolUseBlock` covers three kinds: `BrowserToolUseBlock`, `ComputerToolUseBlock` and the generic `ToolUseBlock`. The first two are unions of specific blocks. `BrowserToolUseBlock` alone has 31 variants, among them `BrowserNavigateToolUseBlock`, `BrowserListTabsToolUseBlock` and `BrowserNewTabToolUseBlock`.

Setting the generic block beside one specific block, the computer toolset's `ComputerKeyToolUseBlock`, shows how much more the specific type fixes.

| Field | `ToolUseBlock` | `ComputerKeyToolUseBlock` |
|---|---|---|
| `type` | `"tool_use"` | `"tool_use"` |
| `id` | string | string matching `^[a-zA-Z0-9_-]+$` |
| `name` | string of at least one character | `"key"` |
| `input` | `map[unknown]` | `ComputerKeyInput` |
| `toolset_name` | optional string or null | `"computer"` |
| `caller` | defaults to `{"type":"direct"}` | `ToolUseCaller` |

On the generic block, `toolset_name` gives the toolset family when the tool_use belongs to a toolset member. When present as a string, it is 1 to 64 characters long and matches `^[a-zA-Z0-9_-]+$`.

Both blocks draw `caller` from the same three possibilities, which together make up `ToolUseCaller`. `DirectCaller` marks an invocation that came straight from the model, `ServerToolCaller` marks one generated by a server-side tool, and `ServerToolCaller20260120` is the third member. The field therefore answers one question in either block: whether the model made the call itself or a server tool made it on the model's behalf.